A clinical result rarely stays a clinical matter. If a Phase III trial designed to show superiority narrowly misses that endpoint, the consequences can run on to the company's timeline, its cash runway and its valuation. An analyst can have this chain modeled as a decision tree in a follow-up prompt, after the first due-diligence memo is done. Claude Opus 5.5 suits the request because it keeps the trial science and the financial filings in context together. The result reflects the inputs provided and is not financial advice.